Locking the approval of a single tool on a plugin's MCP server in Claude Desktop on 3P takes three values. The first is the server's name, copied with the plugin's own capitalization into `serverName`. The second is the tool's name as the server reports it, placed in `toolName`. The third is `allow`, `ask` or `blocked`, placed in `permission`. All three fields are required. The tool name and permission form one item of a `tools` array, and that array sits beside `serverName` in an entry of `orgPluginSettings`. This entry uses placeholder names:

```json
{
  "serverName": "TicketServer",
  "tools": [
    { "toolName": "read_ticket", "permission": "allow" },
    { "toolName": "delete_ticket", "permission": "blocked" }
  ]
}
```